**Update Workspace: further HTTP 400 codes**

Update Workspace, a beta endpoint of the Claude API at `POST /v1/organizations/workspaces/{workspace_id}`, has seven HTTP 400 error codes besides those that name storage, external keys or user profiles. They are `access_transparency_required`, `approval_required`, `baa_confirmation_required`, `grant_required`, `human_review_not_available`, `organization_not_eligible` and `workspace_policy_violation`. The endpoint places the code in the response body under `error.details.error_code`.